**Claude built me a planner page yesterday on my laptop. Do I have to dig up that old chat to see it again? Can I pull it up on my phone?**

There's no need to hunt for the conversation. A custom artifact, meaning an interactive page like your planner that Claude builds from scratch, opens beside the conversation when it is created and is also saved on the Artifacts page in the sidebar. From that page you can open it again later. This works on the web, in the desktop app and in the mobile app, so the planner you made on your laptop can be opened from the Claude mobile app on your phone.